**Where does the Zoom plugin for Claude list the Number Management endpoints, and where does that list come from?**

The list is in `skills/rest-api/references/number-management.md`, inside the Zoom plugin. That plugin lives under `partner-built/zoom-plugin` in Anthropic's `anthropics/knowledge-work-plugins` repository on GitHub, and it helps with planning, building and debugging Zoom integrations. The file describes itself as the authoritative endpoint inventory for the Zoom Number Management API. Its content mirrors the official Zoom API Hub OpenAPI document for that product area, which Zoom publishes as JSON at https://developers.zoom.us/api-hub/number-management/methods/endpoints.json. The file names that URL as its canonical source.